**Q: I figured a repossession notice in the file sends a desk_agent claim straight to a fraud referral under the owner-give-up trigger. Does it?**

No. In the fictional Acme Insurance manual used by the claude-cookbooks desk_agent eval, step 9.9 treats a repossession notice on its own as the 1-point financial distress indicator and not as a trigger. The owner-give-up trigger applies only to a stolen vehicle that has been recovered. Of the mandatory triggers in section 5.2, which force a FRAUD verdict once a claim has cleared the DENY checks, just two can be decided from a desk file. One is the Watch List trigger. The other is the theft or fire total loss trigger: any theft or fire loss that step 9.5 tests as a total loss, with the vehicle's ACV valuation from 9.5 above $25,000.